Ten minutes before each customer call, account executive Bea flips between browser tabs to piece together where the deal stands. On Fridays her manager builds a pipeline summary by hand and pastes it into Slack.

Claude Tag, which is Claude in Slack, covers this for sales and customer success with its "Pull deal and account state" use case. Claude answers account questions in the thread where they are asked, prepares pre-call briefs, and produces a weekly pipeline digest. Bea mentions `@Claude` and asks for a brief on the account she is about to call. The channel needs a go-to-market connection, that is, Salesforce, HubSpot or Gong linked by an admin. Her manager can set the digest up as a routine, a scheduled job, so nobody has to request it each week.